CodeRabbit's planning system "is not meant to replace Claude Code's Plan Mode," according to David Loker, the company's VP of AI, quoted in an Anthropic article of May 27, 2026. He described it as "a higher level orchestration that happens before Claude Code." Its job, in his account, is to point Claude Code in a narrow and right direction, with everything that needs to be explicit made explicit and the team aware of all the assumptions being made.